Connector permissions on Claude Enterprise custom roles are additive across roles, the same as capabilities. When a member's groups give them more than one custom role, the most permissive grant for each tool applies. A tool set to "Blocked" on one role and "Always allow" on another therefore resolves to "Always allow" at this step. The organization-wide tool policy is applied afterward and can still make the result stricter.